**I've got a grab bag of problems: feeding in PDFs, getting reliable JSON back, screening user content, testing my prompts. Does any part of the Claude Cookbooks cover that kind of thing?**

All four are covered in the Advanced Techniques category of the Claude Cookbooks (anthropics/claude-cookbooks on GitHub). The PDF upload recipe parses PDFs and passes them as text to Claude. The JSON mode recipe aims to ensure consistent JSON output from Claude. For screening content, one recipe uses Claude to create a content moderation filter for your application. For testing prompts, the automated evaluations recipe uses Claude to automate the prompt evaluation process. The same category also has a recipe on techniques for efficient prompt caching with Claude.